Late in the evening, a deal team's staffer has seen many rounds of edits go into a client presentation. She wants a short list to tick off so that she knows which kinds of review the deck has passed.

The Deck Check Report template ends with such a list. The template comes with the ib-check-deck skill in the Pitch Agent plugin, published in Anthropic's anthropics/financial-services repository, and its Final Checklist has five checkboxes:

```markdown
## Final Checklist
- [ ] Numbers reconciled
- [ ] Narrative matches data
- [ ] Language meets IB standards
- [ ] Charts sourced
- [ ] Formatting consistent
```

IB stands for investment banking. The five items echo the kinds of issue that the skill classifies: figures, the fit between story and data, wording, chart sources and formatting. The checklist is the last part of the report, after the Summary and the Critical, Important and Minor Issues sections.